# Decision guide: arguments or AskUserQuestion in a Claude Code slash command

A Claude Code slash command is a Markdown file, with optional frontmatter, that can receive input through command arguments such as `$ARGUMENTS`, `$1` and `$2`. It can also stop and ask the user something while it runs by calling the AskUserQuestion tool. The plugin-dev plugin in the anthropics/claude-plugins-official repository contains a command-development skill, and that skill's interactive-commands reference is a guide to building commands that collect feedback and reach decisions through this tool.

**First, check whether an argument can carry the input.** The skill says that simple arguments work poorly for some kinds of input: a choice between complex options with trade-offs, a selection of several items from a list, a decision that needs explaining, or preferences and configuration gathered interactively. In those cases it advises calling AskUserQuestion during execution rather than depending on arguments.

**Choose AskUserQuestion when:**

1. The user faces a multiple-choice decision and needs explanations.
2. The options are complex enough that context is required to pick one.
3. More than one item may be chosen.
4. The command is collecting preferences for configuration.
5. The workflow changes course according to the answers.

**Choose command arguments when:**

1. The value is simple, such as a file path, a number or a name.
2. The user already has the input.
3. The workflow should be scriptable and automatable.
4. The invocation should be fast, and a prompt would slow it down.

Two cases show how the lists apply. A command that works on one file whose path the user knows takes that path as an argument. A command that must settle on OAuth 2.0, JWT or Session authentication, each with its own trade-offs, asks a question with described options.